**Developer actions that disconnect customers without an Anthropic email**

Deleting an app cuts off all of its customers at once, and none of them is emailed. The same silence follows when the developer's own Admin unlinks someone in the Console, when the test user who approved is taken off **Test users**, or when a refresh token is reused over 30 seconds after it was first used. Approving again with different scopes sends nothing either, though the customer remains linked because a new connection takes the old one's place. These are the no-email cases of Linked billing, a beta on Claude Platform.